**Q: Anything I need to monitor while idle cleanup is disabled? We set `dispatcher.retentionDays` to `0` for a rollback of self-hosted Claude Managed Agents and may be on 0.17.x for a while.**

Watch your disk space. Idle cleanup is what deletes a session's `/workspace` files after a set idle period, so with it off, idle sessions keep their files and that storage isn't reclaimed. The same holds on Docker Compose with `CMA_SANDBOX_WORKSPACE_KEEP=0`.

Turning cleanup on early isn't the way to free space. It should stay off as long as you run 0.17.x or earlier, and after a backup restore until your usual idle limit has passed. Once the limit can return, copy the files you need first, since sessions past it can lose them within minutes.